**I inherited an old script that uses `anthropic.HUMAN_PROMPT` and `anthropic.AI_PROMPT`. What are they called in version 1.x of the Python SDK? I can't find the new names anywhere.**

You can't find them because no new names exist. The `anthropic` Python SDK 1.x removed both `anthropic.HUMAN_PROMPT` and `anthropic.AI_PROMPT` without a replacement constant. That sets them apart from removals such as `BetaBase64PDFBlockParam`, which maps directly to `BetaRequestDocumentBlockParam`. A find-and-replace to another SDK name won't repair your script, and the code has to stop depending on these two constants.

Look at the model too if the script still uses Text Completions. Such code usually pins a retired model (`claude-2.x`, `claude-instant-*`), which returns a 404 whichever SDK version you run.